`ToolAnnotations` received from an untrusted server should never be the basis for a client's tool use decisions, according to version 2026-07-28 of the Model Context Protocol (MCP) specification. These annotations are optional properties that describe a tool to clients. Values like `readOnlyHint` (the tool does not modify its environment) and `destructiveHint` (the tool may perform destructive updates) are hints, and the tool's actual behavior may differ from them.